# What a Claude Code heap dump can and cannot show

The memory of a Claude Code process divides into two parts. One is the JavaScript (JS) heap, and the other is native memory, which sits outside the heap. The `/heapdump` command measures both but takes a snapshot of only the first.

The measurement appears as a summary in the conversation. It gives total process memory, the split between heap and non-heap, and any leak indicators, such as fast memory growth or an unusually large number of open handles. It also says which of the two parts dominates, and that answer determines the method. When the heap dominates, the `.heapsnapshot` file can be loaded in Chrome DevTools through Memory → Load and sorted by retained size to reveal what holds the memory. When native memory dominates, the snapshot is blind to it, and the summary's leak indicators belong in the report instead.

Snapshot contents depend on version and flags. On Claude Code v2.1.359 or later, message text is omitted by default. Running `/heapdump --with-text` in a terminal session, with Remote Control off, shows the text that is using the memory. A snapshot made that way, or made on an earlier version, contains the full conversation and credentials. The default snapshot on newer versions still includes names from the user's data, such as file names. No `.heapsnapshot` file should be shared or posted on a public issue.

Reports go to https://github.com/anthropics/claude-code/issues with only the `-diagnostics.json` file attached. That file holds the statistics behind the summary, without conversation content or credentials.